**Choosing a control by who should have write actions**

Who should be able to write through the remote Microsoft 365 connector in Claude Desktop on 3P determines the control an administrator picks. If nobody should, the administrator revokes the write scopes. If only certain people should, the scopes are revoked for the tenant and then granted one user at a time. If everyone should, accepting the admin consent link does it. All three take effect in Microsoft Entra. When the dividing line is the device, the write tools are blocked on the other devices through Claude Desktop managed configuration, using the `toolPolicy` setting.